Before handing Claude a week's worth of refactoring tasks, platform engineer Ingrid wants to know which model will do the work and at what effort level. She had planned to find out by opening each task after it starts.

There is one place to look beforehand. Ingrid is working in Projects, the Claude Code feature where Claude coordinates a stream of related work by starting a thread for each task; it is in public beta on Pro, Max, Ultra, Team, and Enterprise plans. The model and effort for new threads are set in the **Threads** setting, found under **Project settings > General**. Checking it belongs to the preparation for a new project's first batch, alongside writing project instructions and trying one small task. Ingrid opens **Project settings > General**, reviews **Threads**, and then sends her tasks.